**Which IDs the Compliance API file metadata endpoint accepts**

A tagged file ID such as `claude_file_abc123` identifies a file in the Claude Compliance API. When a project's attachments endpoint returns a `project_file`, its id works for a metadata lookup too. Either kind of value goes in the same place in the URL, the string path parameter called `claude_file_id` in `GET /v1/compliance/apps/chats/files/{claude_file_id}` (Get file metadata). One endpoint therefore serves both chat files and project files.